Once a Team or Enterprise organization has its desktop extension allowlist enabled for Claude Desktop, an Owner decides which extensions members may use. Both permitting and withdrawing are a few clicks. To permit one, the Owner opens the "Desktop" tab under Organization settings > Connectors, views the available extensions with "Browse extensions", picks one, and confirms with "Add to your team". Withdrawing a permitted extension goes through its "..." button, where the command is "Remove from allowlist."